The agent for a fish hatchery's feeding schedule saved cleanly, and its tool host is on the allowlist. Yet the feeder tools are absent. The host's name resolves only to an address in `192.168.0.0/16`.

That private address is a known cause on self-hosted Claude Managed Agents. By default the server connects to an allowed hostname only at a public address. When the name resolves only to private addresses, saving succeeds but the tools from the Model Context Protocol (MCP) server are missing.

For a name that resolves into `10.0.0.0/8`, `172.16.0.0/12`, or `192.168.0.0/16`, keep it in `mcp.allowed_hostnames`, add it without a port to `mcp.private_hostnames`, and apply the change. Do this only if you control the name's DNS records, since whoever controls them can point the server at other private addresses in the network. The hatchery's developer manages those records herself, so this fix fits.